**Q: How does the S&P Global funding-digest skill structure the code that builds its slide?**

The skill, found in the anthropics/financial-services GitHub repository, creates one PowerPoint slide with the pptxgenjs JavaScript library:

```javascript
const pptxgen = require("pptxgenjs");
const pres = new pptxgen();
pres.layout = "LAYOUT_16x9";
pres.title = "Deal Flow Digest";

const slide = pres.addSlide();
const SLIDE_W = 13.33; // 16:9 slide width in inches

pres.writeFile({ fileName: "/home/claude/deal-flow-digest.pptx" });
```

Before the file is written, five parts are added in order: a dark header bar, a row of four stat cards (Total Raised, # Rounds, Avg Pre-Money, Largest Round), key takeaways with logos, a centered top deals table with Capital IQ links, and a footer. Claude is also told to use factory functions, not shared objects, for shadows and repeated styles, per the pptxgenjs pitfalls guidance.